**Q: Tax season is coming and I'm new to TRES Finance. Which report shows our capital gains, and will I have to add up the yearly totals myself?**

Use the Realized Gains & Losses report, whose API type is `EXTENDED_RAW_TRANSACTIONS`. The TRES Finance report catalog, part of the `tres-report-advisor` skill for Claude Code, calls it the go-to report for tax and capital gains. You won't need to total the years by hand, because the Summary Per Year tab gives annual totals at a glance. The export has four tabs in all: Summary Per Asset, Summary Per Year, Summary per Tx Activity and raw_data.